**What values can a thread's status take in Managed Agents on Amazon Bedrock? I'm writing a switch statement.**

You need four cases. The `status` field on a session thread in the beta Managed Agents API on Amazon Bedrock reports the thread's current execution status, and it is one of `"running"`, `"idle"`, `"rescheduling"` or `"terminated"`. Its type is `BetaManagedAgentsSessionThreadStatus`. There is no "archived" value in that list. Whether a thread has been archived shows up in a separate field, `archived_at`, which holds a date-time once the thread is archived and is null otherwise.